ZDR, short for zero data retention, has the status "Not eligible" for Claude Managed Agents (beta), permission policies included. The status applies to the `/v1/agents`, `/v1/sessions` and `/v1/environments` endpoints. A single exception exists: self-hosted Managed Agents under Legacy ZDR. Sessions in Managed Agents are stateful resources, and a session's transcript persists until the developer deletes it.